Priya runs the technical side of a customer support team whose agents take phone calls through Zoom. She wants her backend to receive the audio and text of those calls while they are happening, and she isn't sure whether Zoom's live media pipeline reaches beyond meetings.

It does. The zoom-rtms skill, part of the partner-built Zoom plugin in the GitHub repository anthropics/knowledge-work-plugins, lists Zoom Contact Center Voice support among the March 2026 protocol changes to Zoom Realtime Media Streams (RTMS). With that change, RTMS covers Contact Center Voice audio and transcript scenarios.

The skill advises treating Contact Center Voice as the same transport model used for meetings, webinars and Video SDK sessions, because the core signaling and media socket model is shared once connected. The difference is that Contact Center Voice has its own RTMS/ZCC Voice event family with product-specific payloads, which Priya's backend must handle.